Released on June 30, 2026, Claude Sonnet 5 now has the status Active (legacy). It can still be used, and its retirement is set for not sooner than June 30, 2027. That date is an earliest bound, not a scheduled shutdown day. The current Sonnet model is Claude Sonnet 5.6, and developers who still use Claude Sonnet 5 should consider migrating to it.